Asking dozens of questions about one large document calls for requests that share a system prompt and differ in their user message. With the Anthropic Python SDK and the Message Batches API, the document sits in `shared_system`, a list of text blocks where the document block has `"cache_control": {"type": "ephemeral"}` for prompt caching. One request per question, labeled `analysis-0`, `analysis-1` and so on, comes from a comprehension over `enumerate(questions)`:

```python
requests = [
    Request(
        custom_id=f"analysis-{i}",
        params=MessageCreateParamsNonStreaming(
            model="claude-opus-5-6",
            max_tokens=16000,
            system=shared_system,
            messages=[{"role": "user", "content": question}]
        )
    )
    for i, question in enumerate(questions)
]
```